A weather dashboard team replaces its GitHub tokens on a regular schedule. On replacement day an agent session that is rewriting the chart code is still open, and the developer would rather not start a new one just to hand over a different token.

Claude Managed Agents treats a mounted repository as a session resource with its own ID, and its token can be rotated on the existing session. The Ruby SDK does it in two beta calls, listing the resources to get the ID and then updating:

```ruby
listed = client.beta.sessions.resources.list(session.id)
repo_resource_id = listed.data.first.id

client.beta.sessions.resources.update(
  repo_resource_id,
  session_id: session.id,
  authorization_token: "ghp_your_new_github_token"
)
```

`update` takes the resource ID positionally and the session as `session_id:`. Using `first` assumes that the repository leads the list. Sessions can also hold files or further repositories, and a memory store entry has no `id`.